A startup's first engineer is about to build an agent that works through invoices in a web app all afternoon. She asks what starting configuration keeps cost and context under control.

Anthropic's May 13, 2026 article on computer and browser use with Claude suggests a three-layer default for long-running computer use agents.

The first layer is cache breakpoints, the markers that tell prompt caching what to reuse. One goes on the stable prefix and three on trailing tool results, cleared and re-placed each turn.

The second is a cache-aware rolling buffer with `keep_n = 3` and `interval = 25`, which replaces older screenshots with placeholders in batches so the prefix stays unchanged between prunes.

The third is server-side compaction (beta), in which the API summarizes the conversation, triggered around 150k input tokens with a custom prompt. A client-side truncation pass accompanies it so that her local history matches the server's view.